An administrator of a Claude Enterprise organization who wants to see how much each member may spend, and how much each has already spent this period, can get both figures from one Claude API call. That call is a GET request to `/v1/organizations/spend_limits/effective`, named List Effective Spend Limits. The organization type matters: the endpoint serves Claude Enterprise organizations and does not work for Claude Console organizations.